Retail, travel, telecom and ticketing platforms that want an agent on Claude have working examples to begin from. For these four verticals Anthropic supplies reference implementations of a customer-facing shopping agent and of a merchant agent for store staff, along with a Claude Code plugin meant as the starting point. All of these pieces come in Anthropic's blueprint for building commerce agents.